# Which trace assertions are safe to write?

Automated tests that inspect OpenTelemetry traces need assertions that match what the platform emits. This guide sorts common candidates for a Claude Managed Agents session with async tools (beta, header `managed-agents-2026-04-01`). A span is one timed record in the trace. A turn span is the one that covers a period in the `running` status, and scripts are what make calls in a session with async tools.

## Keep

**"The span of a call that the API runs has a turn span as its parent."** This matches the platform's behavior. The parent is specifically the turn span in which that call runs, so the test can be that precise.

## Drop

**"Every script shows up as a span."** No script does. Scripts have no OpenTelemetry span, so this assertion fails on a healthy session. The reverse is also useless: the absence of a script span says nothing about whether a script ran.

**"The number of call spans equals the number of calls."** The two can differ. When a call has no event, it gets no span, so the trace holds fewer call spans than there were calls.

**"Call spans and model requests never share time."** The span of an API-run call can overlap model requests. A test that demands a strict sequence of request, call, request would flag normal behavior as a defect.

## Rewrite

**"Call spans are nested under their script."** There is no script span to nest under. Change the expected parent to the turn span.

**"Call time plus model request time equals the turn span's length."** Overlap can make the same seconds count twice in that sum. Check each span's start and end separately, and don't assert on the total.